Organization settings > Programs is the Claude Console location where an organization Admin finds the programs Anthropic has issued to the organization. Each program appears as a card, and the card states whether the program applies automatically or needs workspaces assigned. The Cyber Verification Program, for example, applies automatically to every workspace that meets its requirements. Roles other than organization Admin cannot view or manage grants.